# Operator questions about self-hosted Claude Managed Agents

These answers apply to a self-hosted Claude Managed Agents server, which has its own database and its own workers.

**Where do I see my agents and other resources?**
In the console on your server. The Claude Console doesn't display resources that live on a self-hosted server.

**We already run self-hosted sandboxes with the hosted service. Do we need new workers?**
No. The same workers can serve your own server, but you have to reconfigure them to point at it.

**What happens if an environment has no worker?**
Sessions still start. Each one runs until its first call that needs a worker and stalls there, and no error is raised. A successful session start therefore doesn't show that a worker is available.

**How many environments need a worker?**
All of them. Keep one polling each environment.

**Does every tool call need a worker?**
MCP tools and web tools don't need one.

**What changes while an agent is paused?**
Requests for new sessions, messages, and tool confirmations return a `400` error. The agent's open sessions also report their state differently: `status` becomes an object where it is normally a string. In the C# and Go SDKs, the field is named `Status`.

**How do I tell a pause from a missing worker?**
A pause is visible in the object-valued `status` and in the `400` errors. A missing worker gives no error, so check whether a worker is polling that session's environment.